Section 2.3.3 Assessment of Potential Risks and Benefits closes the risk/benefit discussion in the FDA clinical protocol template used by the clinical-trial-protocol skill in Anthropic's anthropics/healthcare repository. It should give the rationale for the necessity of exposing participants to risks and summarize the ways the study design minimized those risks. It should also contain a justification that weighs the risks of participating in the study against the value of the information to be gained.